An airline's crew-rostering assistant runs Claude Opus 5.6 on Google Cloud and already appends `role: "system"` messages partway through conversations. Its developer now wants some of those notes to last a single turn and wonders whether that requires a different model or host.

It does not. Turn-scoped system messages, which set `"clear_at": "next_user_message"` so that Claude receives the text for one turn only, are in beta on the same models and platforms as other mid-conversation system messages. Those platforms are the Claude API, Amazon Bedrock, Claude Platform on AWS, Claude Models on Google Cloud (Anthropic managed or Google managed) and Microsoft Foundry. On Bedrock's bedrock-runtime, access is through InvokeModel only, not Converse.

What changes is the request: it must carry the beta header `mid-conversation-system-clear-at-2026-08-21`. With Anthropic's Python SDK, call `client.beta.messages.create` and pass `betas=["mid-conversation-system-clear-at-2026-08-21"]`.